**Q: What details does Claude record per incident in an oncall handoff?**

In the `oncall-handoff` template from Anthropic's claude-tag-oncall plugin, each incident block is headed by date, short title, severity, start-to-mitigated time with timezone, the thread link, and the incident channel link if one exists. Four lines follow:

- **What happened:** one plain-words sentence on what the service does and what happened, before any metric or monitor name.
- **Impact:** a number and unit over a window, with a percentage, and who noticed first.
- **Cause and fix:** the confirmed cause with an evidence link and what changed, noting if the fix is temporary. Otherwise it reads "undiagnosed, contained by `<action>`".
- **Watch for:** the linked metric or query that would show the problem returning.